# Worked example: onboarding Meridian Solutions with Cowork

This walkthrough follows Claude Academy's vendor onboarding example for Cowork, a workspace in the Claude Desktop app. The user has selected **Work in a folder** in the chat bar and chosen the folder containing the vendor tracker, contract templates and vendor details. The Claude in Chrome connector, which Cowork uses for browser work, is turned on.

**Tracker.** Claude adds Meridian Solutions with David Chen as primary contact, IT Consulting as service category, an annual value of $150,000 and the status Pending MSA.

**Portal.** Claude opens the procurement portal in a new browser tab and completes the intake form with details read from the folder. The finished form is left for the user to review and submit.

**Contract.** Claude creates the master service agreement (MSA) from the template, saves it to the Documents folder and continues with the remaining vendors.

Throughout the run, the progress panel shows which files are being read and what Claude is doing at each step, so the user can redirect work in progress if anything looks wrong.

**Follow-up 1** reuses the same vendor details for a non-disclosure agreement (NDA). SOWs and other vendor documents can be requested in the same way.

```text
Also generate an NDA from our template at ~/Documents/Templates/NDA-Template.docx and save it in the same folder as the MSA.
```

**Follow-up 2** gathers vendor files in a dedicated folder:

```text
Create a folder called Meridian-Solutions in ~/Documents/Vendors and move the MSA there. Also save a copy of their contact details as a text file.
```